**Q: We run our own git server for the plugin marketplace, with no credential and no pin on the entry. Auto-install worked in my head, but not on devices, and the log mentions "its address leads to a public host". What does Claude Desktop mean by that?**

Claude Desktop on 3P writes "its address leads to a public host" to `main.log` when a marketplace entry has no credential and its server redirects git to a public host. For an unpinned git marketplace, that message means Claude Desktop installs and updates nothing from it automatically. Look at where your server sends git when it requests the repository.

A related case has the same result: an unpinned entry with no credential also gets no automatic installs or updates if its server gives no answer.